The per-job cost report for a video-subtitle localization agent never matched the team's actual spend. Its script read two numbers from each Claude API response, `usage.output_tokens` and `usage.output_tokens_details.thinking_tokens`, and assumed they covered all the work behind the reply.

Both counts leave out other model calls made along the way. Three kinds are excluded: compaction summaries, advisor calls, and attempts made before a server-side fallback. Long subtitle jobs that triggered any of these used tokens that the script never saw.

Those calls show up as entries in `usage.iterations`, so the report needs to read that field too. One limit applies: entries in `usage.iterations` have no thinking count of their own. The report can include those calls, but it can't break out how many of their tokens went to thinking, Claude's reasoning before an answer.